Elation Health reduced chart review time by 61% with Claude, according to a case study summary on Anthropic's healthcare solutions page. Anthropic says the reduction helps primary care clinicians spend less time on documentation and more time on patients. Kyna Fong, CEO and Co-Founder of Elation Health, says on the same page that the company chose Claude for the strength of its model and its reputation for responsible AI.